**Waiting less while testing Claude Code telemetry**

Each time Ingrid, a DevOps engineer at a game studio, adjusts her collector, she starts Claude Code and stares at an empty chart for about a minute before new numbers show up. The wait makes every small test slow.

The delay matches Claude Code's default OpenTelemetry export interval for metrics. Two environment variables control how often data is sent, and both take milliseconds. `OTEL_METRIC_EXPORT_INTERVAL` defaults to 60000 ms, which is 60 seconds. `OTEL_LOGS_EXPORT_INTERVAL` defaults to 5000 ms, or 5 seconds.

While debugging, Ingrid can shorten the metrics interval to 10 seconds:

```bash
export OTEL_METRIC_EXPORT_INTERVAL=10000  # 10 seconds (default: 60000ms)
export OTEL_LOGS_EXPORT_INTERVAL=5000     # 5 seconds (default: 5000ms)
claude
```

Reduced intervals are meant for debugging. Once the collector works, she resets them for production use.